**A local file that Claude Desktop suddenly ignores**

Claude Desktop can stop reading a local configuration file altogether, even the `bootstrapUrl` that tells it where the organization's bootstrap server is. One cause is an admin pushing a single key through device management to change the consent prompt for bootstrap-delivered values. When that key, `trustBootstrapDelivery`, arrives alone by device management, the entire installation counts as managed and the file is disregarded. For a deployment built on a local file, the correct location for the key is that same file, beside `bootstrapUrl`.